The `retry-after` header answers the question of how long to wait: a Claude SDK pauses for as long as it says before trying again. On a response that lacks it, the SDK falls back to exponential backoff from 0.5 to 8 seconds. Code that calls the Claude API with no SDK has to supply this behavior itself, honoring both `retry-after` and `x-should-retry` and applying backoff and a retry limit.